`ANTHROPIC_API_KEY` and `ANTHROPIC_AUTH_TOKEN` override Workload Identity Federation entirely in the Anthropic SDK, because they rank above it in the credential precedence chain, the order in which the SDK resolves credentials. A team migrating from API keys to federation must unset both. Blanking them is not a reliable substitute, since a variable holding an empty string can still occupy its slot in the chain.

```bash
unset ANTHROPIC_API_KEY
unset ANTHROPIC_AUTH_TOKEN
```